**Decision Guide: Matching a Browser Problem to a Chrome DevTools MCP Capability**

Chrome DevTools MCP, a plugin in the Claude marketplace, has 29 tools across browser automation, performance profiling, network analysis and debugging. The cases below pair common questions with the capability that addresses them. Quoted prompts are examples from the plugin's listing.

**If the layout may break on a phone or at an unusual size,** use emulation. The plugin imitates mobile devices and custom viewports (the visible page area) so that responsive designs can be tested.

**If the question is what the page requests,** use network inspection, for example: "List all network requests made when the dashboard loads".

**If a script is failing,** have Claude read the console messages. Their stack traces are source-mapped, meaning tied back to the original source code. Claude can also execute JavaScript in the page context.

**If you need a record of the page's state,** choose between a screenshot, which shows how the page looks, and a DOM snapshot, which captures its element structure.

**If the page is slow during an interaction,** ask for a trace: "Record a performance trace while I scroll the page and tell me what's slow".

**If you want an audit of a page with a summary,** ask: "Run a Lighthouse audit on this page and summarize the results".

**If the job is only a basic browser task,** consider slim mode, which the plugin offers for lighter work of that kind.